Priya, a retired nurse, uses Claude only on her phone and no longer owns a computer. She wants to close her account for good and wonders whether she must borrow a laptop to do it.

The deletion itself doesn't require one. A Claude account can be permanently deleted on the web at claude.ai and also in the mobile apps, Claude for iOS and Claude for Android. Priya can do it from the app she already has. There is one exception: in some scenarios a user must contact Anthropic's support team instead, and her account settings will note it if that applies.

Deletion can't be undone. If she wants to keep her data, the export must happen beforehand on web or desktop. On a Pro or Max plan, she must also cancel the subscription and wait for it to lapse first.